**Microsoft 365 connector sign-ins (Claude Desktop, third-party deployments)**

The Microsoft 365 connector changed how it stores sign-ins in Claude Desktop v4.29.0 (2026-10-27), for third-party deployments. It began keeping each saved sign-in per `tenantId`, `clientId`, `azureCloud` and `continuousAccessEvaluation`. As a result, connected users sign in again once after the update. On Windows, where `microsoftAuthDefaultAccount` is `enabled`, those users get the account picker from then on.